**Questions and Answers on Structuring a Zoom Video SDK Program for Linux**

The answers come from the Video SDK for Linux architecture guide in the partner-built Zoom plugin, published in the anthropics/knowledge-work-plugins repository.

*Which headers does the complete bot example use?*
It includes `zoom_video_sdk_api.h`, `zoom_video_sdk_interface.h` and `zoom_video_sdk_delegate_interface.h`, followed by the macro `USING_ZOOM_VIDEO_SDK_NAMESPACE`.

*Where do the Qt5 libraries come from?*
The SDK requires them and bundles them in its package. They are copied out of `samples/qt_libs/Qt/lib/`, and the versioned libraries get symlinks.

*In what order does the example start?*
Startup has four steps. `CreateZoomVideoSDKObj()` makes the SDK object. `sdk->initialize(init_params)` applies the domain `"https://zoom.us"`, `enableLog`, `logFilePrefix` and heap memory modes. `sdk->addListener(new BotDelegate())` registers the delegate, which receives the SDK's callbacks. Finally, `sdk->joinSession(ctx)` joins the session.

*How does it stay alive and shut down?*
A loop sleeps for 100 milliseconds on each pass. When it exits, the program leaves the session, cleans up the SDK and destroys the SDK object, in that order.

```cpp
while (running) {
    std::this_thread::sleep_for(std::chrono::milliseconds(100));
}
sdk->leaveSession(false);
sdk->cleanup();
DestroyZoomVideoSDKObj();
```

*How does a Qt interface display video frames?*
A renderer inherits both `QWidget` and the pipe delegate, converts each YUV frame to a `QImage`, and emits a signal, a step that the guide marks as thread-safe.

```cpp
class QtVideoRenderer : public QWidget, public IZoomVideoSDKRawDataPipeDelegate {
    Q_OBJECT
signals:
    void frameReceived(QImage frame);
public:
    void onRawDataFrameReceived(YUVRawDataI420* data) override {
        QImage img = ConvertYUVToRGB(data);
        emit frameReceived(img);
    }
};
```

A slot attached with `connect` then updates the UI on the main thread, for instance with `videoLabel->setPixmap(QPixmap::fromImage(img))`.